Dev wants lighter review for code that Claude wrote, on the assumption that such commits come from his team's trusted automation. In Claude Approvals, he can test authorship in `.claude/approvals.yml` with a condition on `pr/authors`, the fact that holds the accounts that wrote or pushed a commit and the account that opened the pull request:

```yaml
if: "ALL pr/authors = bot:claude"
```

Here `bot:claude` can match Claude's apps. On github.com, it can also match commits that a Claude cloud session made and signed.

That second case breaks Dev's assumption. Anyone with write access to the repository can have a cloud session commit code of their choice, and that commit can match `bot:claude`. Approvals can't tell whose cloud session made a commit. A match therefore doesn't show who chose the code, and a verdict that Dev lightens on this condition is open to any colleague with write access.